`subject_prefix` is a match field on a Claude API Workload Identity Federation rule that checks the subject of a workload's identity token. Use it if your issuer always writes the subject in the same format, and have the prefix name your organization or project along with the branch or environment. The trailing `*` matters: a `subject_prefix` without one must equal the whole subject.